**Getting cloud recording usage from Zoom Video SDK**

To retrieve a usage report for cloud recording in the Zoom Video SDK API, send a GET request to the `cloud_recording` path among the report endpoints:

```
GET https://api.zoom.us/v2/videosdk/report/cloud_recording
```

This report sits under the Video SDK Reports tag, apart from the Cloud Recording tag, whose operations list, delete and recover recordings. In the endpoint inventory kept by the partner-built Zoom plugin (anthropics/knowledge-work-plugins), its summary reads "Get cloud recording usage report" and its operation ID is `vsdkReportCloudRecording`.